A team running a chess-coaching app shows students a "how the coach reasoned" panel. After they switch from Claude Opus 4.6 to Claude Opus 4.7, with adaptive thinking on in both, the panel goes blank.

The cause is a per-model default in the Claude API. `thinking.display` chooses which text thinking blocks hold. It defaults to `"summarized"` on Claude Opus 4.6, Sonnet 4.6, Opus 4.5 and Haiku 4.5. It defaults to `"omitted"`, meaning empty blocks, on Claude Fable 5.2, Mythos 5.2, Opus 5.6, Sonnet 5.6, Opus 5.5, Sonnet 5.5, Haiku 5.5, Fable 5.1, Mythos 5.1, Fable 5, Mythos 5, Mythos Preview, Opus 5, Sonnet 5, Opus 4.8 and Opus 4.7.

Asking for summaries explicitly restores the panel text whenever Claude thinks:

```json
{"thinking": {"type": "adaptive", "display": "summarized"}}
```

The value changes neither what Claude generates nor what the team is billed.